Which AWS region should an Enterprise Frontier Safeguards (EFS) bucket live in? The one entered in the Claude Console, because "Test setup" fails for a bucket in any other region. The template's command uses `us-east-1`, and that value changes only if the Console displays another region. Leave the Console's template file unedited, deploy it as a single stack, then press "Test setup". The region goes in the `--region` option of `aws cloudformation deploy`:

```bash
aws cloudformation deploy --stack-name anthropic-storage-<RoleDigest value> \
  --region us-east-1 --template-file <this file> \
  --capabilities CAPABILITY_NAMED_IAM \
  --parameter-overrides OrganizationId=... BucketName=... RoleDigest=...
```